Two former law school classmates compare jobs over lunch. Mei is the only lawyer at a small startup and does a bit of everything, while Jon has a narrow remit at a very large company. They wonder how one legal tool could be set up for both of them.

The corporate-legal plugin in Anthropic's claude-for-legal GitHub repository addresses this in its cold-start-interview skill, which says that corporate counsel roles "vary more than almost any other in-house function." In its examples, a solo general counsel at a 50-person startup runs M&A, manages the cap table and acts as board secretary, while a corporate counsel at a Fortune 500 company might own only §16 filings and the disclosure committee process.

That variation is the skill's reason for being modular. Running `/corporate-legal:cold-start-interview` finds out which areas are live for the user and builds only the relevant practice profile.